### Which SDK version identifies context rows, MCP instruction tokens and plugin origins

Picking out one context category by identifier, splitting MCP server instruction tokens by server, and finding the plugin or file behind an agent or skill entry all call for TypeScript Agent SDK v0.3.304 or later. In the `getContextUsage()` response, typed `SDKControlGetContextUsageResponse`, the matching fields are `id` on `categories` rows, the `mcpInstructions` array of `{ serverName, tokens }` objects, and `pluginId` and `path` on `agents` and `skills.skillFrontmatter` entries.

```typescript
// q is the Query object that query() returned
const usage = await q.getContextUsage();
for (const agent of usage.agents) {
  console.log(agent.agentType, agent.pluginId, agent.path);
}
```